**Which authorization results an MCP client should discard**

Some results that come back during the OAuth authorization code flow are best thrown away. Among its guidance on open redirection, where malicious redirect URIs steer users to phishing sites, version 2026-07-28 of the Model Context Protocol (MCP) specification recommends comparing each result with an original value that the client holds. If the value is missing or differs from the original, the client SHOULD drop that result. The value being used and verified is the state parameter.